**Where do Claude Code plugins end up on disk after I install them?**

Look in `~/.claude/plugins`. That directory holds cloned marketplaces, installed plugin versions, per-plugin data, and `installed_plugins.json`, the record of what is installed. Its contents are managed by `claude plugin` commands. Plugins synced from your claude.ai account download into the subdirectory `~/.claude/plugins/synced/`.

Two kinds of plugin don't run from a copy there. One installed from a marketplace `command` source in link mode is stored as links (a `command` source requires Claude Code v2.1.229 or later). One listed by relative path in a marketplace you added from a local path loads in place from its source directory.